At a family-run moving company, Keisha's brother sometimes answers quote requests from his phone without telling her. She does not want a second reply written as though nobody had responded, and she does not want the same email analyzed twice.

When the inbox-manager skill in Anthropic's Small Business plugin hands an email to another skill, it sends the whole thread and also passes along what it already knows, so that the work is not repeated. It includes three things:

- which bucket, or triage category, it had put the item in
- any deadline or amount it extracted
- whether anyone at the business already replied

A quote request handed to `speed-to-lead` thus arrives with word that Keisha's brother has answered. A bill handed to `ap-processor` arrives with any due date and amount that inbox-manager already pulled out.